**Turning on the Code tab in Claude Desktop for Claude for Government**

An administrator in Claude for Government who enables the **Claude Code** switch and expects Claude Desktop's **Code** tab to come on has used the wrong control. The tab runs Claude Code with a sign-in handled by Claude Desktop. It does still pick up the environment variables in the `env` block of the device's Claude Code managed settings. The switch that activates the tab is named **Code in Claude Desktop**.